**Can a job code serve as a password?**

A property-management bot runs tenant deposit checks that take several minutes. Its developer, Callum, notices that Claude sometimes mentions a brief code for each check, and he considers treating any text that quotes the code as a confirmed outcome.

The code is the short reference that the Claude API gives each async tool call, meaning a custom-tool call that is answered with `"status": "running"` first and its outcome later. It's intended for Claude alone, but it isn't secret. It can appear in Claude's responses or thinking, and anyone who can read those, such as the tenants who chat with the bot, can see it.

The reference doesn't prove that a result is real, so Callum can't base trust on it. Late results are tool output and should be handled as untrusted, and any approval before releasing a deposit belongs in his own code.